**Q: I exported `ANTHROPIC_VERTEX_PROJECT_ID` and `CLOUD_ML_REGION` for the Anthropic managed version of Claude Models on Google Cloud. Those are the right variables for Java, yes?**

Those two belong to `VertexBackend`, which is for the Google managed offering. For Claude Models on Google Cloud (Anthropic managed), the Anthropic Java SDK uses `GoogleCloudBackend`, which is in beta and comes from `com.anthropic:anthropic-java-google-cloud`. Its `fromEnv()` method reads:

* `ANTHROPIC_GOOGLE_CLOUD_WORKSPACE_ID`
* `ANTHROPIC_GOOGLE_CLOUD_PROJECT`
* Google Application Default Credentials

Install the artifact beside `anthropic-java` and wire the backend in:

```java
AnthropicClient client = AnthropicOkHttpClient.builder()
    .backend(GoogleCloudBackend.fromEnv())
    .build();
```

`GoogleCloudBackend.builder()` is also available for creating the backend.